**Port 3001 and the `/mcp` path**

Requests sent to `http://localhost:3001/mcp` reach the MCP Apps example server, which is written in TypeScript and listens on port 3001 through Express. They pass through `cors()`, `originValidation(...)` and `express.json()` first, and the route registered with `expressApp.all` then forwards `req`, `res` and `req.body` to the Model Context Protocol handler. That handler is the result of wrapping `createMcpHandler(createServer)`, where `createServer` builds the `McpServer`, in `toNodeHandler`.

```typescript
import { toNodeHandler } from "@modelcontextprotocol/node";
import { createMcpHandler } from "@modelcontextprotocol/server";

const handler = toNodeHandler(createMcpHandler(createServer));
expressApp.all("/mcp", (req, res) => void handler(req, res, req.body));
```